Yuki designs the interface of a text editor that already acts as a Model Context Protocol (MCP) client and shares folder locations with servers. She is redoing the settings screen and wonders whether the protocol prescribes how users choose those folders.

The feature involved is MCP Roots, the filesystem locations a client exposes to servers, and the protocol mandates no particular user interaction model for it. Roots typically appear in workspace or project configuration interfaces. One option is a workspace or project picker where users select directories and files. Yuki can pair it with automatic workspace detection based on version control systems or project files, or choose any other pattern that suits the editor. Since Roots is deprecated as of protocol version `2026-07-28`, her team SHOULD also plan a migration to tool parameters, resource URIs, or server configuration.